**Subclassing `BetaAbstractComputerToolset20260801`**

`BetaAbstractComputerToolset20260801` is the beta base class for a computer toolset driver in the Anthropic TypeScript SDK. It is imported, along with `BetaComputerToolsetOptions` and `BetaToolsetCallContext`, from `@anthropic-ai/sdk/helpers/beta/toolsets`. The subclass passes its options to `super(options)` and overrides tool methods. `Backend` below stands for your own type: a VNC client, a remote-desktop API, xdotool or anything else that reaches the desktop.

```ts
import {
  BetaAbstractComputerToolset20260801,
  type BetaComputerToolsetOptions,
  type BetaToolsetCallContext,
} from '@anthropic-ai/sdk/helpers/beta/toolsets';
import type { BetaComputerLeftClickInput } from '@anthropic-ai/sdk/resources/beta';

export class MyDesktop extends BetaAbstractComputerToolset20260801 {
  protected backend: Backend;

  constructor(backend: Backend, options: BetaComputerToolsetOptions) {
    super(options);
    this.backend = backend;
  }

  protected override async left_click(ctx: BetaToolsetCallContext, input: BetaComputerLeftClickInput) {
    await this.backend.click(input.coordinate, input.text);
  }
}
```